Tomasz administers his company's Anthropic organization and scripts his routine chores. He writes a script to edit the rule that lets an outside workload exchange its identity for Claude API tokens, plugs in his Admin API key, and cannot get the call accepted.

The key type is the cause. Update Federation Rule (`POST /v1/organizations/federation_rules/{federation_rule_id}`), a beta endpoint of the Claude API, does not accept Admin API keys. It requires an OAuth access token carrying the `org:admin` scope. Such a token has two possible origins: the `ant auth login --scope org:admin` command, or a workload identity federation rule, which mints OAuth tokens for an external OIDC identity. Tomasz logs in first:

```bash
ant auth login --scope org:admin
```

His script then sends the OAuth access token in the `Authorization: Bearer` header in place of the Admin API key.